Media generated through the code execution tool on the Claude API comes with a signed credential when you download it from the Files API. This covers supported images, video, and audio, and it extends to files that skills create. The credential follows the C2PA standard and is called a Content Credential. The behavior is tied to the Claude API and to supported media types, so check that a format is supported before expecting a credential on it.